**We've got two Okta apps for Claude, one SAML and one OIDC. Is fixing the email mapping in one enough?**

No. Some organizations configure separate OIDC and SAML apps in Okta for Claude, and in that setup the email attribute mappings must be aligned in both apps.

Claude matches a single sign-on (SSO) login to a SCIM-provisioned seat by an exact email string, so the email each app sends has to agree with the provisioned one. The safest field for SCIM and SSO alike is `user.email`. Check the SAML app under Sign On → SAML Settings → Attribute Statements, and the OIDC app under Sign On → OpenID Connect ID Token → Claims. This applies to Enterprise plans and Console organizations using SCIM provisioning.